Before sending a company profile to a client, a vice president wants to know where the business description and the recent headlines came from. If the profile was made with the fsi-strip-profile skill, part of the investment-banking plugin in Anthropic's anthropics/financial-services repository, the skill spells out its sources for a strip profile, the bankers' term for a dense company profile. The primary sources are company filings, reached through BamSEC and SEC EDGAR, specifically "Item 1. Business" and the MD&A, along with investor presentations and the corporate website. For news, the skill points to press releases from the last 90 days, M&A activity and guidance changes. The vice president can check the business text against the filing and expect the skill's press-release coverage to span the last 90 days.